For an hour, Yusuf has been coaxing Claude Sonnet 5.5 on claude.ai to recite its standing instructions. He makes a trip-planning widget for cycling holidays and wants to see how Anthropic words its own guidance before he writes his. What he has collected so far is a file of fragments he cannot verify.

None of that effort is needed. The system prompt, meaning the instructions Claude Sonnet 5.5 runs with on claude.ai and in the Claude apps, is public. Its text is at https://platform.claude.com/docs/en/release-notes/system-prompts/claude-sonnet-5-5.

Yusuf can delete the fragments and read the published version. Two limits on its scope matter: the page is for Claude Sonnet 5.5, and it shows the prompt used on claude.ai and the Claude apps.